**Using my own fetch implementation with the Claude client**

*We have an in-house `fetch` wrapper. Can the TypeScript SDK use it, and do I have to overwrite the global to do that?*

It can, and overwriting the global is only one of two routes. By default, the Anthropic TypeScript SDK (`@anthropic-ai/sdk`) requires a global `fetch` function to be defined. To substitute a different one, you can hand it to the client:

```typescript
import fetch from "my-fetch";

const client = new Anthropic({ fetch });
```

Or you can polyfill the global, meaning you assign your function in its place:

```typescript
import fetch from "my-fetch";

globalThis.fetch = fetch;
```

In both snippets, `my-fetch` stands for your own module. Since you'd prefer to leave the global alone, choose the `fetch` client option.